Chats, projects, and artifacts are not carried into Claude automatically when they were made in the standalone Claude Science app. That prior work remains on whichever computer or device ran the app. Anthropic stated this on December 2, 2026, in the changelog entry announcing that access to Claude Science (beta) was moving into Claude.